Every morning an allotment gardener records the greenhouse temperature in a notebook. He was away for four days in May, and those lines are blank. He wants the season drawn as a line, but he worries that a tool will fill in the empty days with guesses or adjust his figures, leaving a picture that shows readings he never took.

Pagespool addresses this worry in its listing for Graph Maker, a plugin in the Claude marketplace that turns numbers into graphs. The listing states: "A missing reading stays a gap, and no number is changed." By Pagespool's account, then, the four unrecorded days would appear as a gap in the graph, and the temperatures he did record would be plotted as he wrote them. He can supply the log with its blanks intact and has no need to invent values for the missing mornings.